**We used the Claude Science desktop app on a Team plan. A colleague says Anthropic trains on our data and owns whatever code Claude wrote. True?**

Both claims are wrong for Team and Enterprise plans, where Anthropic's Commercial Terms of Service apply. Under those terms Anthropic "may not train models on Customer Content from Services," and it may use content to improve its models only when your organization expressly chooses to allow it. On ownership, as between the parties and to the extent permitted by applicable law, your organization "retains all rights to its Inputs" and "owns its Outputs." That includes the analyses, code, and results your researchers produce with Claude Science. Safety feedback that a member sends when Claude's safeguards pause a chat does go to Anthropic to improve its safety systems. The standalone app has since closed, and Claude Science is now in Claude.